# Worked example: tracing a fallback credit recovery in Python

A user asks, "How do I prevent buffer overflows in C?" The application sends the question to `claude-opus-5-5` and falls back to `claude-opus-4-8` after a refusal. It uses fallback credit, a Claude Platform beta that bills a retry on another model at cache read prices when the retry presents the refusal's credit token.

One function sends every request. It passes the beta header `fallback-credit-2026-07-01` through `betas` and uses `anthropic.omit` to leave the token parameter out when there is nothing to send.

```python
client = anthropic.Anthropic()

def send(model, messages, token=None):
    return client.beta.messages.create(
        model=model,
        max_tokens=1024,
        cache_control={"type": "ephemeral"},
        messages=messages,
        fallback_credit_token=token or anthropic.omit,
        betas=["fallback-credit-2026-07-01"],
    )
```

Suppose the first response is a refusal with a token, partial text and no server tool blocks. The application lists three `(messages, token)` attempts:

1. The original messages plus the partial response as an `assistant` turn, with the token.
2. The original messages alone, with the token.
3. The original messages alone, with no token.

```python
for index, (retry_messages, retry_token) in enumerate(attempts, start=1):
    try:
        response = send("claude-opus-4-8", retry_messages, retry_token)
        break
    except anthropic.BadRequestError:
        if index == len(attempts):
            raise
print(response.model)
```

If attempt 1 succeeds, `break` ends the loop. A 400 error on attempt 1 is caught as `anthropic.BadRequestError`, and attempt 2 follows. When both token attempts are rejected, attempt 3 runs without the credit and costs the normal price. A 400 on the final attempt is re-raised, since nothing remains to try.